**Q: I'm curious about the ordering here. If my CRM is disconnected, why wouldn't Claude ask me to fix that before building the estate brief?**

The estate-and-tax-brief skill in Anthropic's Claude for Financial Advisors plugin puts that offer last on purpose. It tells Claude to offer to connect the missing CRM, or to ask the advisor to summarize the last meeting manually, only after the brief file is written. The skill's reasoning is that "a brief with one pending section is the deliverable, while a question with no brief behind it is a stall". It adds that in a single exchange the advisor may never see a file at all if the question comes first. So the CRM recap is marked pending, the brief is written, and the offer follows.